Maintainers and trusted collaborators of the Model Context Protocol (MCP) project may make use of AI when contributing to MCP projects. The AI Contribution Policy gives the reason: they have been vetted both to understand the project deeply and to have the domain expertise to steer AI agents in the right direction. Their role brings no exemption from transparency, because the same disclosure policy applies to them, meaning AI assistance and its extent must be declared.